At a staff meeting, someone mentioned "the four Ds" of working with AI, and Priya, who teaches secondary-school history, nodded without knowing what they were. Later she could recall only that each word began with the same letter, and she had no idea what they had to do with running a class.

The phrase refers to the 4Ds of the AI Fluency Framework: Delegation, Description, Discernment, and Diligence. The Claude Academy course "AI Fluency for educators" connects those four terms to a teacher's work. One of its stated outcomes is that participants can explain how Delegation, Description, Discernment, and Diligence apply to teaching practice. For Priya, taking the course answers both of her questions: what the four words are, and how each one bears on the way she teaches.